Telling ints from floats in the TypeScript port of toml 0.10.2 is done with `Number.isInteger` rather than `isSafeInteger`. An integral float then drops its ".0", a difference from Python that is tolerated and normalized in parity comparison. The gap between `1e-05` and `0.00001` gets similar treatment but needs a marker. Non-finite values have no such leeway: they must print exactly `nan`, `inf` or `-inf`, with no TODO permitted. These rules are items 3 and 4 of amendment A2 in `examples/run1-toml/RULEBOOK.md`, anthropics/code-migration-kit-with-claude-code.